**Q: How do I cap what Claude can charge me each month for going past my plan limits? And can I remove the cap later?**

Both controls are in Settings > Usage in your Claude account. They apply to usage credits, the pay-as-you-go billing that Pro, Max, and Ultra subscribers can enable for usage beyond their included limits. Click "Adjust limit" to set a monthly spend limit, which is the maximum amount you're willing to spend on usage credits each month. Usage on credits stops once you reach that figure. If you'd rather have no spending restrictions, select "Set to unlimited" instead. Without a cap, usage on credits still ends if your balance runs out with auto-reload off.